**Q: My understanding is that several cache breakpoints on recent messages act as fallbacks for each other in a Claude computer use agent. Is that the point of spreading them out?**

Yes. Anthropic calls this graceful degradation in "Best practices for computer and browser use with Claude" (May 13, 2026). The most recent breakpoint can be invalidated by events such as an image prune (replacing old screenshots), a compaction (summarizing the history) or a change to a tool definition. When breakpoints are spread across several recent positions, an earlier one can still hit after the latest one fails. The prefix up to that earlier breakpoint is then read from cache instead of being paid for at full input cost.